Web analytics with no cookies, no IP storage and no personally identifiable information (PII), and with GDPR compliance by default, is how one entry in the Claude marketplace on claude.com characterizes its own product. The platform making that privacy-first claim is Savri. Visitors to its marketplace page see it summarized in a single line: "Privacy-friendly web analytics, ask in plain English."